**Finding the dictation privacy terms that fit an account**

Which description of dictation data applies depends on the kind of product a person uses. Someone on Claude Free, Pro or Max, or using Claude Code with one of those accounts, falls under the consumer description. A customer of Claude for Work or the Anthropic API falls under the commercial one. These separate accounts of the personal data collected when a user speaks a prompt in the Claude mobile apps come from Anthropic's Privacy Center.